A support team lead at a bicycle shop chain has two requests for her developer. She wants a dashboard that shows past customer messages and emails, and she wants a button that sends a reply.

In Zoom Contact Center, those two requests need two different classic OAuth scopes, the named permissions that an app asks for. The classic scopes reference in the Zoom plugin for Claude's oauth skill lists them this way:

- `contact_center_messaging:read:admin` is associated with List message history, List email message history and List work item message history.
- `contact_center_messaging:write:admin` is associated with Send a message.

The history view therefore uses the read scope, and the reply button uses the write scope. Because the write scope lists only Send a message, the developer requests both for a dashboard that reads and replies.